**Choosing between cancel and decline after a user responds**

Keeping a user's submitted values away from an MCP server and telling that server the request was cancelled are two different goals. After a user answers an elicitation (a server's request for input), a Claude Code `ElicitationResult` hook meets the second goal with `"action": "cancel"` in `hookSpecificOutput`. The first goal calls for `decline`, which reaches the server without the user's values:

```json
{"hookSpecificOutput": {"hookEventName": "ElicitationResult", "action": "decline"}}
```